**"The buffered event is the truth"**

"The buffered event is the truth" is a streaming rule in the Chat SDK × Claude Managed Agents quickstart (anthropics/claude-quickstarts). According to the quickstart, previews (the text fragments streamed before the buffered `agent.message`) are best-effort, never persisted, and always a verbatim prefix of the final text. Reconciliation is therefore a matter of sending what remains and then ending the post:

```
final.slice(sent.length)
```

If a preview's model request errored, its buffered event never arrives, and `span.model_request_end` closes that preview.